To catch relabeled work, a bakery chain's budgeting tool refetches every Cowork cloud session nightly and compares cost codes. The developer wants a signal that says when a label changed.

For Claude Enterprise organizations, the Compliance API's Activity Feed records `ccr_session_tags_updated` when a remote (cloud) session's tags change. Polling the session list by `updated_at` can miss such edits, so this activity is the way to follow them.

It has limits. The activity names only the IDs of the tag keys that changed, never a key's text or a value. To see current tags, read `session.tags` from `GET /v1/compliance/apps/sessions/remote/{session_id}/messages`. Moving a session into or out of a project records no such activity. And when a chat continues in a session, a tag change on that session is recorded as `claude_chat_tags_updated`, so the tool should watch for both activity names.